**Branching on who called the tool**

A dispatcher that treats script-made calls differently from ordinary ones needs only two strings. On the Claude API, ordinary tool use is tagged `"direct"`, and calls made from code execution through programmatic tool calling are tagged `"code_execution_20260120"`. A comparison against `"code_execution_20260521"` would never match, even on requests that declared that version. Both tags appear as the `type` inside `caller`, present on each `tool_use` block. This Python check runs on a block held as parsed JSON:

```python
from_code = block["caller"]["type"] == "code_execution_20260120"
```